A finance lecturer is preparing a workshop on company valuation and wants a worked example in which Claude values a business, tests shaky assumptions, models risk and compares good and bad outcomes. He would rather study an existing design than sketch one from nothing.

The Financial Modeling Suite, an example custom skill (a self-made expertise package for Claude) in the Claude Cookbook notebook "Building custom Skills for Claude" from October 15, 2025, covers those four needs:

- **DCF valuation** builds complete discounted cash flow models.
- **Sensitivity analysis** tests how changing variables affects the valuation.
- **Monte Carlo simulation** models risk with probability distributions.
- **Scenario planning** compares best, base and worst cases.

He uploads the skill first, as the notebook does, and then names its skill ID in a request. The notebook's own test asks for a DCF valuation with a sensitivity analysis on WACC and terminal growth.